**I'm new to Glean. Our documents only tell part of the story, since a lot depends on who made a call and which project it belonged to. Does Glean have anything that ties those together for Claude?**

It does, and the component is called the Enterprise Graph. Glean's Enterprise Graph connects company knowledge with the people, projects and decisions behind it. Glean's listing in the Claude Marketplace says this linking helps Claude understand how work gets done, and it presents the feature under the heading "Ground AI in company context." Glean describes itself there as a context platform for enterprise AI, powered by Claude, with Glean Assistant for finding answers and Glean Agents for completing multi-step tasks.